**Reusing an `http`/`https` allowlist for WebSocket handshakes (TypeScript)**

To judge a WebSocket handshake by the same host list that governs page navigation, swap its scheme before the check. Use `https://` in place of `wss://` and `http://` in place of `ws://`:

```typescript
const asHttp = url.replace(/^wss:\/\//, "https://").replace(/^ws:\/\//, "http://");
const ok = isAllowed(asHttp);
```

The step is needed because `isAllowed()` (`is_allowed()` in Python), the check in the browser toolset's example URL policy, passes just `about:blank` and listed hosts over `http` or `https`, so an unmodified WebSocket URL fails. The toolset is in beta in both SDKs, and an ordinary request hook doesn't see handshakes, so run this in a hook that does.